**Finding recent artifacts and labelling simulated charts in Claude Code**

A chart drawn from made-up values is marked as simulated directly on the chart, a behavior of Claude Code's bundled dataviz skill. Locating a recently opened artifact depends on a different feature: a last-opened time for each artifact, held in the Artifact tool's list. Claude Code 2.1.336 delivered both changes on December 3, 2026.